`aws_s3`, `gcp_cloudstorage` and `k8s_configmap` are SPIRE Server BundlePublisher plugins that help keep an Anthropic federation issuer's inline keys current. Configured with `format = "jwks"`, such a plugin pushes the trust domain's JWT signing keys to external storage on every rotation, so JWKS (JSON Web Key Set) updates for Claude API federation can be automated without exposing a public discovery endpoint. Publishing is only the first half: the issuer's inline keys still need to be updated through the Admin API.